**Q: Doesn't Claude just read the diff when it reviews a PR? What does the output even look like?**

It reads more than the diff. The check run from Claude's pull request review lists each finding with a severity (Important or Nit), a file and line, and the issue. One row from a PR adding a claim status panel to an insurer's portal, where claims-core is the older system behind the backend:

| Severity | File:Line | Issue |
|---|---|---|
| Important | portal/src/claims/StatusPanel.tsx:22 | Compliance: the panel fetches on every render. plan.md says it must cache, because claims-core allows 50 requests a second |

That finding exists only because the compliance pass defined in the `REVIEW.md` policy reads the committed `plan.md`, the implementation plan. A reviewer looking at the diff alone would not have that file open.